# Help desk notes: four tickets after a Claude Desktop on 3P import

Each ticket came from a user who moved Claude Desktop on third-party (3P) data to a new device with an export file.

**Ticket 1: "My chats are here, but my memory isn't."**
Chats, tasks, their attached and output files, and some preferences such as keep-awake settings and prompt suggestions all move. Memory normally does too, project memory included. This user had paused memory on the old device, in which case it sits in the export file but isn't imported.

**Ticket 2: "My custom instructions are gone."**
**Instructions for Claude**, in **Settings > Your Claude**, is not part of an export. The user copies the text across by hand. On an old device running a version before 19.9903.0, the text is under **Instructions for Claude** (**Settings > Appearance**) and **Global instructions** (**Settings > Cowork**).

**Ticket 3: "I found my slide deck, but I can't comment to Claude from its page."**
The user must first continue the imported chat or task that made the deck. Designs and decks move only with Claude Desktop 18.19841.0 or later on both devices, are imported if the administrator has turned on Design and Slides, and show up under **Artifacts**. Earlier comments on them don't move.

**Ticket 4: "My SSH session appears, but it isn't connected."**
Code sessions on an SSH host or in Windows Subsystem for Linux (WSL) don't move. The zip file can contain a copy of the conversation, and an imported copy is a session on the new device with no link to the host or to WSL.